**Q: I've clicked through every admin page in Claude Enterprise looking for where to paste our IP ranges. How do I actually enable IP allowlisting?**

A: You enable it through Anthropic. There are two steps for a Claude Enterprise organization:

1. Compile a list of all the CIDR ranges (blocks of IP addresses, such as 10.0.0.0/8) that your organization needs.
2. Share that list with your Anthropic Contact or with Anthropic's Support team.

They can add the ranges to your account's allowlist, which enables the feature. Make the list complete before sending it, since leaving out a required range could lock users out of Claude. IP allowlisting is offered on Enterprise plans only.